New replies to an outbound email sequence need sorting and answering. Within the Meerko plugin for Claude, one component groups those replies by intent and writes draft answers, which the user then approves. Meerko's Claude marketplace listing calls this component triage-replies and says that it uses the Meerko MCP (Model Context Protocol) server, as do find-leads, first-customers, pipeline and write-sequence.